**Our team took the Enneagram and DISC a while back. Am I right that Cloverleaf can put those existing results to work inside Claude?**

Yes, that is how Cloverleaf presents its Claude integration. It takes personality and strengths assessments that your team has already taken and turns them into coaching you can use in the moment, inside Claude. The assessments that Cloverleaf names include DISC, 16 Types, Enneagram and Motivating Values, so both of yours are on the list. One condition applies: the integration requires a Cloverleaf account with completed assessments, so check that your account has them before you connect it to Claude.